**Q: Which GleanMark tools handle analysis, availability checks and comparing marks? Exact names, please.**

The GleanMark plugin for Claude, which provides live U.S. trademark research, lists these among its tools.

Analysis:
- `analyze_portfolio_risk`
- `analyze_prosecution_history`
- `analyze_ttab_proceeding`

Availability:
- `check_brand_availability`
- `check_domain_availability`

Comparison:
- `compare_marks`

The "ttab" in `analyze_ttab_proceeding` refers to the Trademark Trial and Appeal Board. GleanMark's listing says that prosecution history analysis and TTAB proceeding analysis are two of the four research tools that save their analysis to the user's GleanMark account so it can be reopened. The other two are Office Action research and TTAB pleading research, and every other GleanMark tool only reads.